Nobody at an architecture practice remembers whether a former colleague ever submitted the request to join the safeguards beta for their building-code lookup assistant. The developer is about to email around to find out, but a button label already answers the question.

Only eligible organizations can get Enterprise Frontier Safeguards (EFS), a beta on Claude Platform, and an organization that Anthropic hasn't approved must apply first. The **Enterprise Frontier Safeguards** card in the Verification Portal (portal.anthropic.com) shows where the company stands. **Apply** means the company needs to submit an application. **View** means the company has already applied, and the next step is to wait for the decision.

If the developer can't sign in to the portal, the Anthropic account team or Anthropic support can help.